# Worked Example: One Chat Session with the Zoom Video SDK for Web

This example follows an app built on calls from the chat guide in the partner-built Zoom plugin for Claude. `chatClient` is the SDK's chat client, and `chatManager` is an initialized instance of the guide's example class `ChatManager`.

**Step 1: show the history.** The app prints the current session's chat history, using each message's sender name and text.

```javascript
const history = chatClient.getHistory();
history.forEach(msg => {
  console.log(`${msg.sender.name}: ${msg.message}`);
});
```

**Step 2: display a shared image.** `downloadFile(messageId, fileUrl)` downloads a file from a message and returns a cancel function. The app wants to display the image, so it adds `true` to receive a blob and makes a URL from it.

```javascript
const blob = await chatClient.downloadFile(messageId, fileUrl, true);
const url = URL.createObjectURL(blob);
```

**Step 3: the host disables chat.** Changing the chat privilege is reserved for the host.

```javascript
import { ChatPrivilege } from '@zoom/videosdk';

await chatClient.setPrivilege(ChatPrivilege.NoOne);
```

**Step 4: a participant tries to send.** `chatManager.sendMessage('Hello everyone!')` first calls `getPrivilege()`. The value is `ChatPrivilege.NoOne`, which means chat cannot be sent, so the method throws "Chat is disabled".

**Step 5: chat returns.** The host can set `ChatPrivilege.EveryonePublicly`, which permits only messages to everyone, or `ChatPrivilege.All`, which permits private messages as well. With `All` in force, `sendMessage` calls `sendToAll` when no receiver ID is passed and `send` when one is.

**Step 6: an oversized file.** `chatManager.sendFile(file, receiverId)` throws if `file.size` exceeds `maxFileSize`, measured in bytes. It also throws when file transfer is disabled.